**I read five answers before and after moving to a smaller Claude model and they looked fine. Nothing automated checks our outputs. Good enough to ship?**

Not for a model change. A manual before/after spot-check of a handful of real answers is a valid gate for free wins, the Claude API cost changes such as prompt caching or token hygiene that should leave quality alone. With no outcome check available, those can be applied and measured on cost only.

Model choice, effort and budgets are tradeoff levers: they exchange cost for intelligence, and a spot-check never clears them. Keep the model swap as an unapplied proposal. A minimal eval on roughly 20-30 frozen real requests is the cheapest route to a keep-or-revert decision.